From 40 to 45% of an engineer's time before AI, the share spent writing code fell to roughly 20% about a year later, and review and specifications took up more time. These are internal estimates by the healthcare company Doctolib, reported in Anthropic's case study of its Claude Code use. Jean-Claude Kuo, a Staff Product Manager at Doctolib, read the change as Claude helping teams leave execution-heavy workflows for more review-driven and cross-functional ways of working.